**Q: I'm on a Pro plan and I was sure Claude Code defaulted to Sonnet for us. When did it start opening on Opus?**

The switch came in Claude Code v2.1.280. In that release, `default` changed to resolve to Opus 5.5 on subscription plans and on the Anthropic API, whereas earlier versions used Sonnet on Pro and Team Standard. The same release also moved the `opus` alias to Opus 5.5 on four providers: the Anthropic API, Claude Platform on AWS, Amazon Bedrock, and Google Cloud's Agent Platform. If you prefer Sonnet for lighter, well-scoped tasks, change the model with `/model`.